If three configurations advance from the model, effort and thinking sweep of a measured latency search and four sets of changes are to be tried, the full plan is twelve measurements on the Claude API workload, since each set runs on each configuration. All twelve are reported in a single table. Where a set includes per-message effort, its values are reset for every configuration to that configuration's own accepted levels. The sets of changes switched on together are called combinations.